Local sessions in Claude Desktop on 3P, the desktop app that sends inference through a third-party provider, depend on the user's device. The computer must be on and awake to run long processes and scheduled tasks. Sharing also differs from Claude Enterprise: users can't share chats or projects with each other, so they share the output file instead of a link to the chat or project.